A medical science writer has been handed a new disease area and several hundred papers, some peer-reviewed, some preprints, and some held in his company's own archive. Reading them all would take weeks, and he suspects the studies disagree with one another.

Anthropic describes research synthesis as one of Claude's uses for life science teams and says Claude can survey hundreds of papers in hours instead of weeks. According to Anthropic, Claude synthesizes findings across PubMed, bioRxiv and proprietary databases, which covers the writer's three kinds of material. Claude also identifies contradictions among the findings and generates testable hypotheses tailored to the research questions asked. Those hypotheses come with verifiable citations, so the writer can open the cited papers and check them himself.